**Letting one agent delegate to specialists in Claude Managed Agents**

To have one agent spawn specialists and hand them tasks, you don't add spawn or delegation tools yourself. The Claude Managed Agents beta, enabled with the `managed-agents-2026-04-01` header, supplies those tools on its own once it knows which agents make up the team. Create the specialists first, then list their ids in a roster when creating the lead agent, known as the coordinator. With the Python SDK, the roster is the `multiagent` argument of `client.beta.agents.create`, where `agent_a` and `agent_b` are the existing specialists:

```python
multiagent={"type": "coordinator", "agents": [agent_a.id, agent_b.id]}
```